Asana's product team wanted to spend its effort on "the things only we can build," which Chief Product Officer Arnab Bose identified as enterprise-grade integration with the way teams really work in Asana. While building Asana AI Teammates, the team was able to keep that focus because much of the undifferentiated heavy lifting was taken off its hands. Bose gave the credit for this to Claude Managed Agents.